Some `desktop:` policy keys cannot be used by Claude Desktop from a gateway. Such a key used to produce only a warning while startup continued. As of Claude Code 2.1.300 it halts startup instead, and the offending key is named. The command that now stops this way is `claude gateway`.